`task.signal`, the `AbortSignal` of a step's own `AbortController`, reaches `approvedByUser(call.name, call.input, signal)`, `callTool(call.name, call.input, signal)`, `events.send` and the retry sleep in the Claude Managed Agents (beta) TypeScript reference custom tool loop. The first two are the developer's functions and should stop on abort. Controllers are keyed `${step.name} ${call.id}`.

```typescript
start(task.signal).catch((error) => {
  if (task.signal.aborted) return;
  console.error(error);
  process.exit(1);
});
```

Aborts happen when a step is no longer needed and when the loop ends. An error from a task that was not aborted exits the process with code 1.